`limit` is an optional numeric query parameter on the Claude API's List Workspaces endpoint (`GET /v1/organizations/workspaces`). It sets how many items come back on each page. Omitting it gives pages of 20, and accepted values run from a minimum of 1 to a maximum of 1000.

```
GET /v1/organizations/workspaces?limit=100
```

This request asks for pages of 100 Workspaces.